**`resolveSettings()` in the TypeScript Agent SDK reports `permissions.defaultMode` as `'bypassPermissions'`, and it comes from our project settings. So my `query()` sessions will run in that mode, right?**

No. A live session ignores the `'auto'` and `'bypassPermissions'` values when they come from project or local settings. The `resolveSettings()` snapshot doesn't apply that rule: it returns `permissions.defaultMode` as-is from every tier, so either value can show up in the result even though a running session wouldn't use it.

The returned `sources` array lists the raw settings of each source, which helps you see where the value was set:

```typescript
import { resolveSettings } from "@anthropic-ai/claude-agent-sdk";

const { sources } = await resolveSettings({ cwd: "/path/to/project" });

for (const { source, settings } of sources) {
  console.log(source, settings);
}
```

`resolveSettings()` is alpha, so its API may change.